**Q: Which tools does Reddit MCP Buddy expose?**

Reddit MCP Buddy, a Claude marketplace plugin for browsing Reddit in Claude Desktop, provides five tools:

- `browse_subreddit`
- `search_reddit`
- `get_post_details`
- `user_analysis`
- `reddit_explain`

The plugin's listing also names five key features: browsing any subreddit with sorting options, searching Reddit content across all communities, getting full post details including comments, analyzing user profiles with karma and post history, and understanding Reddit culture and terminology. The tool names correspond to those features in the order given here.